**I'm new to the Xero plugin for Claude. Which of its tools cover the big-picture numbers, like how the business is doing overall?**

Four tools in the Xero plugin deal with financial summaries:

- `get_financial_position`
- `get_cash_position`
- `get_profit_and_loss`
- `get_top_customers_by_revenue`

Their names line up with several things the plugin's Claude marketplace listing says you can check. P&L, short for profit and loss, corresponds to `get_profit_and_loss`. Cash position has its own tool in `get_cash_position`, which is a distinct entry from `get_financial_position`. For top customers, the tool name `get_top_customers_by_revenue` shows that revenue is the measure used. These four are part of a list of 20 tools in the plugin.